# Briefing: Successor Liability in diligence-issue-extraction

**Subject.** The diligence-issue-extraction skill, in the corporate-legal plugin of Anthropic's claude-for-legal repository, reads virtual data room (VDR) documents for M&A deals. It includes specific instructions on successor liability, the question of whether a seller's liabilities can reach the buyer.

**Why asset deals are not exempt.** According to the skill, three doctrines can transfer liability even when the deal is structured as an asset purchase: "de facto merger," "mere continuation" and "product line." The skill describes this as the analysis that surprises buy-side clients who think they are buying assets clean.

**What Claude is told to flag.**

- Tort and products-liability claims, whether pending or threatened.
- Environmental matters and cleanup obligations.
- Bulk-sale or fraudulent-transfer exposure. The question posed is whether the seller is retaining enough assets to pay its remaining creditors.
- The seller's post-closing dissolution plan. The skill's stated concern is that plaintiffs chase the buyer if the seller dissolves.
- Whether the purchase agreement has an assumed/excluded-liabilities schedule that actually covers the known exposures.

**Handling the written result.** The skill's memo template begins with a work-product header, which varies with the role of the person using the plugin. A notice follows, explaining that the output is derived from VDR materials that are privileged, confidential, or both, and that it takes on the same status. The notice warns that sending the memo beyond the privilege circle can waive privilege. Its direction is to keep the memo with the matter's privileged files and to decide on distribution deliberately.